An agent's entry for an MCP (Model Context Protocol) server in Claude Managed Agents (beta) gives a name and a URL, with no authentication, as this fragment for PHP SDK 1.0.0+ shows:

```php
use Anthropic\Beta\Agents\BetaManagedAgentsURLMCPServerParams;

$server = BetaManagedAgentsURLMCPServerParams::with(
    name: 'github',
    url: 'https://api.githubcopilot.com/mcp/',
);
```

The authentication is stored elsewhere. An OAuth credential has the type `mcp_oauth` and points at its server through `mcp_server_url`. It is kept in a vault, and a session obtains it when `$client->beta->sessions->create` is called with `vaultIDs: [$vault->id]`.